**I'm fairly new to MCP. Everyone tells me a server kept on a private network simply can't be connected to Claude. Is that still the whole story?**

No. Claude Platform has a feature aimed at exactly that case, called MCP tunnels. It became available on May 19, 2026, and its purpose was to let developers connect to MCP servers located in their own private network.

Note its release stage before you plan around it: MCP tunnels launched as a research preview. The name to search for when you set up access to a privately hosted MCP server is "MCP tunnels."